# Interface spec: the progress panel for a Claude Sonnet 5.6 project assistant

**Problem.** Our web assistant streams responses from the Claude API and fills a side panel with thinking summaries, requested through `display: "summarized"`. On Claude Sonnet 5.5 the panel updated while the model reasoned. Claude Sonnet 5.6 delivers each summary only once the reasoning is over, so the panel sits empty and then fills. The remainder of the response streams as before.

**Requirement 1: survive the wait.** While summaries are in use, the client displays a progress indicator and must not time out before a summary arrives.

**Requirement 2: trial thinking titles.** With `display: "titles"`, Claude Sonnet 5.6 can stream short titles that state what it is working on. The panel lists each title as it comes in. Titles stand in for the thinking summary, so the layout must not reserve space for both. The feature is in beta on Claude 4 and later models.

**Requirement 3: label estimates correctly.** The API adds a note to the system prompt that gives Claude Sonnet 5.6 its approximate writing speed. When a user hands it a task, its time estimate usually assumes that the model does the work itself. The panel must not present that figure as staff time. Plans from Claude Sonnet 5.6 might also omit timelines and waiting periods, such as those in a rollout, so the "Add schedule" button sends an explicit request:

```text
Add a timeline to this plan. Our three web developers will do the work.
```

**Known behavior.** Claude Sonnet 5.6 might mention its speed or repeat the note in a reply. Testers should not file this as a defect.